**Glossary: terms that decide whether Legacy ZDR applies to Claude usage**

**Legacy ZDR.** Legacy zero data retention is an arrangement in which Anthropic does not store customer prompts or responses at rest after the Claude API response is returned, except where needed to comply with law or combat misuse.

**Commercial organization.** This is an organization under Anthropic's Commercial Terms of Service, as opposed to a consumer Claude account. The term matters for Claude Code, which comes under Legacy ZDR when it runs with API keys from such an organization.

**Metrics logging.** When this is enabled in Claude Code, productivity data such as usage statistics is exempted from Legacy ZDR, and it may be retained.

**Anthropic managed.** The label separates Claude Models on Google Cloud (Anthropic managed), where Anthropic is the data processor, from the Google managed offering, where the cloud provider is. The Anthropic managed platform follows the first-party Claude API's data retention policy, as does Claude Platform on AWS. Customers of either can request ZDR.

**Stateful resource.** Claude Managed Agents is one: its session transcripts persist until you delete them, and Legacy ZDR does not cover it.

**Self-hosted Claude Managed Agents.** In this form you hold the transcripts in your own storage, which makes it the exception to the Managed Agents exclusion.

**Covered Models.** The name refers to models that require 30-day data retention unless your organization qualifies to use them with zero data retention. Despite the word "covered," they are listed among the things that Legacy ZDR does not cover, and the Legacy ZDR rule is set for each model individually.